A tabletop-game master app on the Claude API keeps campaign memory in its `system` prompt, and any player can edit it. For campaigns under way, the developer wants that text out of the place where Claude takes it as instruction, even at the price of losing earlier reasoning.

Moving the text out of `system` or the opening message invalidates all earlier thinking in the conversation, because the API checks each replayed block against an unchanged history. The way through is to move the text into `tool_result` form and delete all earlier `thinking` and `redacted_thinking` blocks.

Do this once, between tool rounds, and as a recorded strip: store the deletion with the campaign so later requests never resend those blocks. The alternative, leaving the opening message and `system` as last sent and appending new versions, keeps the thinking produced since they last changed but leaves the old text in place.